Account-wide zero data retention (ZDR) is possible on three cloud platforms: it can cover an entire AWS account on Amazon Bedrock, an entire project on Claude Models on Google Cloud (Google managed), or an entire subscription on Microsoft Foundry. It can also turn on at any time after the Platform Zero Data Retention terms are accepted. A company whose ineligible customers already use the covered models there moves their traffic before accepting, or right away if it has accepted. If Anthropic gave a later date for a model, that model's traffic can move by that date instead.